You can tell whether the Compliance API is on in Claude Platform on AWS from the response to `GET /v1/compliance/activities`. Any list confirms that it's on, and an empty list counts. The off state is cleared by enabling the **Compliance API** toggle and retrying after about 1 minute. You recognize that state by a 400 status with the message `Compliance API is not enabled for this organization`.